The exception class `AnthropicInvalidDataException` is how the Anthropic Java SDK reports a Claude API response property that doesn't match its expected type. Under the default configuration, the arrival of such a response triggers nothing, so `client.messages().create(params)` hands back a `Message` without throwing. The exception is raised only when application code directly accesses the mismatched property. If a program never touches that property, the mismatch produces no exception. To check the whole response upfront instead, call `validate()` on it or enable `responseValidation(true)`.